**Q: We're a small company building on Anthropic's API with no trust and safety staff and hardly any budget. Is there anyone who'll help us set up a child safety program without charging?**

Try Pathways, a free program from the Tech Coalition designed for startups and small to mid-sized platforms. The Tech Coalition is an industry alliance focused on preventing online child sexual exploitation and abuse, and Anthropic is a member. Pathways provides templates for building a child safety program, guidance on detecting child sexual abuse material (CSAM) and on reporting to the National Center for Missing & Exploited Children (NCMEC), help evaluating and accessing detection options, and insight into global regulatory requirements. It also supports platforms on emerging risks such as financial sextortion and AI-generated harms. You can contact the Tech Coalition team for an initial consultation.